The Docker Compose form of `openssl verify` tests two files of a Claude Enterprise MCP tunnel: `data/ca.crt`, the stored certificate authority (CA), and `data/tls.crt`, the stored server certificate. Run it with OpenSSL 3 from the deployment directory on the first host:

```bash
sudo openssl verify -no-CApath -no-CAstore -CAfile data/ca.crt data/tls.crt
```

It reports whether that CA signed that certificate. The switch to a CA that setup added goes on only when the output is `OK`. With any other result, stop and revoke nothing.